**Why a click may need approval when a shell is available**

Starting a program can take only a click, so reviewing keystrokes isn't sufficient on a desktop that offers a way to run commands. With Claude's beta computer toolset (Python and TypeScript SDKs), such a desktop calls for asking a person before both clicks and keyboard input, plus isolation that limits a command's reach to what the task needs. The keyboard danger is direct: under focus, text sent by `type`, `key` or `hold_key` gets executed. If the task can do without them, remove the cause, namely terminals, run dialogs and launchers.